**Q: We've been pasting full documents into our Claude API prompts, and our collection keeps growing. What's the real trade-off if we move to RAG?**

You give up simplicity and get scalability and efficiency in return. Your current method, prompt stuffing, puts all of a document's text in the prompt with the question. It is straightforward, but it runs into a hard limit on prompt length.

Retrieval Augmented Generation (RAG) breaks documents into chunks and includes only the relevant ones in each prompt. Implementing it properly takes more upfront work: a preprocessing step for chunking and a search mechanism for finding relevant chunks. The payoff is that you can work with document collections that would be impossible to handle through prompt stuffing, using smaller prompts that cost less and run faster.